The founder of a small camera-software company proposes two ways to earn from the FFmpeg 7.0.2 code her product includes: charge customers a royalty when they modify or pass it on, and sue a rival seller of the same program over a patent.

Section 10 of the GNU General Public License v3.0, the license that the anthropics/skills repository's THIRD_PARTY_NOTICES.md reproduces for FFmpeg 7.0.2, rules out both. A licensee may not impose any further restrictions on the exercise of the rights granted or affirmed under the License. It gives two examples. The licensee may not impose a license fee, royalty or other charge for exercising those rights. Nor may it initiate litigation alleging that any patent claim is infringed by making, using, selling, offering for sale or importing the Program or any portion of it. That bar includes a cross-claim or counterclaim in a lawsuit.